After adding the beta header `server-side-fallback-2026-07-01` to a history-quiz generator on Claude Sonnet 5.5, a developer still sees refusals come straight back. No second model ever ran.

A request that didn't fall back is a documented troubleshooting case for server-side fallback, the beta in which the Claude API retries a refused request on another model. A fallback needs two things: a refusal from a safety classifier, and the `fallbacks` field. The beta alone changes nothing, and here the field was missing:

```json
{ "model": "claude-sonnet-5-5", "fallbacks": "default" }
```

If a refusal stands even with the field, check the other causes. The category may be excluded or have no recommended model. Default routing drops a model that you can't access, with no error. A request with a schema might also get no fallback. The beta is also on Claude Models on Google Cloud (Anthropic managed).